# Questions and answers on the Update Federation Issuer request and response (Claude API)

Update Federation Issuer is the Claude API call `POST /v1/organizations/federation_issuers/{federation_issuer_id}`. It edits a federation issuer, meaning an external OIDC identity provider that the organization has registered.

**What can go in the request body?**
There are six parameters: `name` and `issuer_url` (strings), `check_jti` and `jwks_polling_disabled` (booleans), `max_jwt_lifetime_seconds` (a number) and `jwks`. All six are optional and may be null.

**Must the request include `anthropic-version`?**
No, that header is optional on this endpoint.

**Can one piece of the JWKS configuration be patched while the rest is kept?**
No. Setting `jwks` replaces the full JWKS shape in a single step. Its value takes one of three types, JWKSDiscovery, JWKSExplicitURL or JWKSInline, or it is null.

**What does the JWKS part of a successful response look like?**
The returned object has `"type": "federation_issuer"` and includes `jwks` among its fields. A discovery-mode issuer's value has this shape, shown with placeholder strings:

```json
"jwks": {
  "type": "discovery",
  "ca_cert_pem": "ca_cert_pem",
  "discovery_base": "discovery_base"
}
```

Beside it are `jwks_polling_disabled_at` and `poll_status`, which contains `consecutive_failures`, `last_fetched_at` and `next_poll_at`.

**Which errors should client code handle?**
Any of the general HTTP errors can come back. In addition, this endpoint lists one error code of its own, `sandbox_egress_restricted`, which arrives with HTTP status 403. The code is found in the response body at `error.details.error_code`.